For an error that arrives mid-stream in the Anthropic SDK for Ruby, the exception's `type` is the more informative field. The stream's response was already open and otherwise successful when the `error` event came, so `status` reveals less, even though the event passes through the usual `APIStatusError.for` factory. As for timing, the SDK retries 408, 409, 429 and 5xx responses, or follows the `x-should-retry` header, and only after that policy is finished does it raise `APIStatusError`.